**Q: I assumed results from the Claude organization Analytics API always come back in ascending order unless I say otherwise. Is that right?**

Not always, because the default depends on what you sort by. Sort direction is set by `AnalyticsOrder`, whose value is either `"asc"` or `"desc"`. For the endpoint's sort column, the default is `asc`. When `order_by` names a metric, the default becomes `desc`, which produces a top-N ranking with the largest values first.

The direction applies to whatever `order_by` specifies. If you omit `order_by`, the direction applies to the endpoint's default sort field instead. So a request that orders by a metric and needs ascending results has to set `asc` explicitly.